**Q: I'm new to this and mostly care about handling whole decks: starting one, opening an old one, getting a PDF out at the end. What does Claude's PowerPoint extension have for that?**

Five tools in the PowerPoint (By Anthropic) extension act on a presentation as a whole. To begin, there is `create_presentation` for a new deck and `open_presentation` for an existing one. To finish, there is `save_presentation`, `close_presentation` and `export_pdf`, the last of which covers the PDF you mentioned. These five are part of a set of 11 tools, and the other six deal with individual slides and their content. The extension lets Claude control Microsoft PowerPoint on macOS using AppleScript automation, and it asks for your explicit permission through macOS security prompts before it accesses PowerPoint.